**Q: What is Brainlabs' "Get Stuff Done" agent?**

Get Stuff Done is a task agent that the media agency Brainlabs runs through its Managed Agents setup inside Notion, where it works tickets on a Kanban-style board. A Notion agent tags a task with "Claude" when it judges the work complex enough, and the managed agent picks it up from there. It draws on the company's library of skills (custom extensions to Claude written by employees) and on connectors to Slack, Google Calendar and other platforms to produce outputs like PowerPoints and research documents. Anthropic's case study notes that the team has put the agent to work on its own projects, including managing the Claude Cowork rollout itself.